**If I tell Claude in Chrome to remove my duplicate Drive files, it'll confirm each one with me first, right?**

Don't count on that. Claude in Chrome may not ask again for each file once you tell it to remove duplicates from Google Drive. Do your checking up front: have the organizing prompt ask Claude to flag anything it thinks you should delete, and go through that list before requesting removal. The safer routine is to have Claude move the files to the trash, with a prompt such as "Move the duplicate files you found to the trash and keep the most recent version of each." Then empty the trash yourself.